**Q: How do I link a permission answer back to its request and to the actual tool call in a Compliance API remote session transcript?**

Use the identifiers on the Control blocks (`type: "control"`) from the "Retrieve remote session messages" endpoint. A request and its answers share a `request_id`. The `tool_use_id`, such as 'toolu_01AbC...', identifies the `tool_use` block that the event concerns, although that block may not be returned. The `tool_name` names the tool, but on a `remote_tool_call` it is the name on the user's computer, which can differ from the `tool_use` block's `name`. All three fields are null when not known or withheld. Check `replay` as well: it is true on a copy of an earlier event, and null otherwise or when not known. The block's `truncated` field is always false.